A spreadsheet at a logistics company lists a mid-tier Claude model at low effort as "failed, too inaccurate" for its shipment-email classifier. That row was filled in weeks ago, and the prompt has been cleaned up since. Nobody has revisited it.

The row is stale. In an eval-driven cost-reduction search, the model × effort walk tests cells, each a pairing of model tier and effort level, and its verdict on cheaper cells expires when the prompt changes. Cleanup can turn a failing cheaper cell into a viable one. In one measured migration, the mid tier's low-effort cell went from 0.64 under the dated prompt to 0.98 after transcript-driven cleanup on the frozen model.

The developer should re-probe a single cheaper cell using the new prompt: one effort notch lower, or one tier lower at the effort that just passed. Their own eval decides whether it now holds.